**A telemetry hook that fails `claude plugin validate`**

A Claude Code mod that hooks telemetry without a filter doesn't pass `claude plugin validate`. The fix is to place `{ to: 'collector' }` between the event name and the hook function when registering it:

```js
on('telemetry.log', { to: 'collector' }, hook)
```

Here `hook` stands for the mod's own function. It runs at the point where a telemetry record is about to be logged, and the event marking that point is `telemetry.log`.